With a long list of sessions on screen, research engineer Wei Ling spends too much time arrowing down row by row to locate the one she named last Tuesday, and several others carry names that no longer describe their work.

Agent view in Claude Code, opened with `claude agents`, has shortcuts for this in the `Agents` keybinding context. All four below require v2.1.288 or later:

| Key | Action | Effect |
| :- | :- | :- |
| Ctrl+F | `agents:find` | Finds sessions by name, with the `n:` filter |
| Ctrl+R | `agents:rename` | Renames the selected session |
| Ctrl+Up, Meta+Up | `agents:previousGroup` | Jumps to the previous group header |
| Ctrl+Down, Meta+Down | `agents:nextGroup` | Jumps to the next group header |

Meta means Option on macOS and Alt on Windows and Linux. Wei Ling presses Ctrl+F to locate the session by name, Ctrl+R to give a selected session a clearer label, and Ctrl+Down to skip whole groups at once.